# How to read Claude Code settings from a mod

A Claude Code mod reads settings with `$.settings.read`, part of the mods API that each hook receives as `$`. The argument decides how much comes back.

**1. Read everything in effect.** With no argument, the call resolves to one object that merges all settings sources in use by precedence. Its top-level keys match those of a `settings.json` file, such as `permissions` and `hooks`.

```javascript
const merged = await $.settings.read()
```

**2. Narrow it to one source.** Pass `source` to skip the merge. A source that holds no settings gives `{}`.

```javascript
const managed = await $.settings.read({ source: 'policy' })
```

Five names are accepted:

| `source` | What it reads |
| :- | :- |
| `user` | `~/.claude/settings.json` |
| `project` | `.claude/settings.json` |
| `local` | `.claude/settings.local.json` |
| `flag` | What is passed with `--settings`, and the SDK's inline settings |
| `policy` | Managed settings |

**3. Narrow it to one key.** On Claude Code v2.1.304 or later, pass `key` to get a single value from the merged settings. Add `source` to get it from that source only.

```javascript
const effective = await $.settings.read({ key: 'spinnerTipsEnabled' })
const fromUser = await $.settings.read({ key: 'spinnerTipsEnabled', source: 'user' })
```

Give `key` the exact name of one top-level key. A dotted path into a nested object isn't accepted, so for a nested value read the top-level key and go into the returned object in JavaScript.

**4. Handle the empty cases separately.** An empty source and an unset key look different. The first resolves to `{}`. The second resolves to `undefined`, both when no source sets the key and when the one named source doesn't set it.